A finance analyst splitting Claude Code spending by model needs two numbers for each Claude model: tokens used and cost. Both are available as daily aggregates, with the caveat that the cost is an estimated figure. The per-model breakdown is the cost analysis capability of the Claude Code Analytics API, which organizations on the Claude API call as part of the Admin API.